`roles/claude.admin` is the only predefined IAM role that can open the Claude Console on Claude Models on Google Cloud (Anthropic managed). The Console is reached from the Google Cloud console. Administration by API is limited as well, since most of the Admin API is not offered on this platform. Where a task can be done either in the Console or through the API or the `ant` CLI, use the API or `ant`.